Because her AWS account can already call one Claude model, a developer building a trivia-night question generator assumes it can call all of them. A teammate suggests trying a different model, and she wants to check before changing any code.

The assumption does not hold in general: Amazon Bedrock sets access criteria for each Claude model individually. For Claude in Amazon Bedrock (the `bedrock-mantle` endpoint), these models are open to all Amazon Bedrock customers:

* Claude Fable 5.1
* Claude Fable 5
* Claude Opus 4.8
* Claude Opus 4.7
* Claude Sonnet 5
* Claude Haiku 4.5

If the teammate's suggestion is not among these six, its criteria appear under Amazon Bedrock model access in the AWS console, at `https://console.aws.amazon.com/bedrock/home#/modelaccess`. Whichever model she chooses, her account needs model access enabled for it, and region availability is a separate thing to check.